**My understanding is that Lindy picked Claude because it tested better on their own workloads. Is that right?**

That matches Lindy's account. After extensive evaluation, the AI agent platform made Claude its default model, and Anthropic's case study names Claude Sonnet 3.5 as the version implemented. Head of Engineering Luiz Scheidegger said, "Claude models simply performed better in our evals and use cases." He gave two specifics: Claude models were better at navigating ambiguity in large context windows, and they made better tool calls in complex workflows such as calendar management and natural language conditions. These are Lindy's own evaluation findings as Scheidegger reported them.